Mei designs landing pages and works with Claude Code inside VS Code, not in a terminal. Claude's latest layout change is wrong, and she has been reverting it file by file in the editor.

The Claude Code VS Code extension lets her rewind from the chat panel. She hovers over a message, clicks its rewind button, and chooses an option:

* **Rewind code to here** reverts file changes to before this message and keeps the whole conversation. It works within checkpointing's limitations: for example, a file that only Bash commands changed isn't tracked.
* **Fork session from here** starts a new branch of the conversation at this message and keeps the file changes.
* **Fork session and rewind code** starts a new branch and reverts file changes to before this message.

To undo the layout and keep the chat, Mei picks **Rewind code to here**.